An esports stats service exports telemetry from Claude Platform to a collector that expects an authentication header. A new hire tries to read the header's value back through the API to reuse it in staging, gets nothing, and blames the company's own encryption key.

The key isn't involved. OpenTelemetry destination settings on Claude Platform, including the name, endpoint URLs, and request headers, are encrypted with Anthropic's key even when the organization uses customer-managed encryption keys (CMEK). The value is missing because request header values are write-only: API responses never return them.

The new hire needs to get the header value from wherever the team originally kept it. When describing what the CMEK key protects, the team should count the destination's settings as outside it.